Rescanning has no dedicated request in the Claude Plugins API, and reading a version never triggers a content scan. Two ways remain for the same files. For an organization-owned plugin in a `manual` marketplace, upload them as a new version, which gets its own scan. Alternatively, use the retry in claude.ai if it is offered; it scans the waiting version or, when there is none, the served version, and no other, such as a pipeline's new build. Contact support if neither way is open.